**Why imported memories may not appear in Claude right away**

A wait of up to 24 hours between finishing an import and seeing the updated memory is expected for some Claude users, while people on the new memory experience see the update shortly after importing. The 24-hour window belongs to the legacy memory experience, recognizable by Memory under Settings > Capabilities or by "Generate memory from chat history" in the updated layout. Importing remains experimental and is unavailable for now to Enterprise plans on that version.